**Q: Minimum app version for local scheduled tasks in Claude Code Desktop?**

Claude Desktop 1.1.5368 or later. On an older version, update the app before trying to create one.

A local scheduled task starts a new Claude session automatically, at a time and frequency you choose, and runs it on your own machine with direct access to your files and tools. With version 1.1.5368 or later installed, you create one from the **Code** tab by clicking **Scheduled** in the sidebar or in its **More** menu. Some apps show the earlier name, **Routines**, in that spot.